**My team gets nervous whenever automation comes up. Were people at JAKALA worried when Claude agents arrived, and did they come around?**

Some teams at JAKALA did fear automation at first, and Amedeo Guffanti said those same teams became its strongest advocates. Guffanti is Global Managing Director of the Activation Business Line at JAKALA, a data and AI company headquartered in Milan. In Anthropic's case study he said the turn came "once they saw the shift in repetitive work translating into more interesting assignments, not fewer assignments." He also described the role of JAKALA's Claude-based agents this way: "The agents do not replace planners. They turn every planner into a senior planner."